`records_transcripts_cases` is the `contents` value to keep in the `anthropic_cms` Terraform module when a platform creates buckets for Enterprise Frontier Safeguards (EFS, beta) on Claude models on Google Cloud (Google managed):

```hcl
contents = "records_transcripts_cases"
```

With this line in place, the platform can review possible misuse. Its bucket then holds records, which are encrypted copies of prompts and responses, along with Safety Cases and readable text copies of flagged prompts and responses.